# Sending and Receiving Screen Share in the Zoom Video SDK for Linux

Screen sharing in the Zoom Video SDK for Linux is split between a helper for outgoing content and a per-user pipe for incoming content. The singleton-hierarchy guide in the partner-built Zoom plugin's video-sdk skill, published in anthropics/knowledge-work-plugins, describes both sides.

Outgoing content belongs to the Share Helper, `IZoomVideoSDKShareHelper`, which `getShareHelper()` on the SDK singleton returns. It governs your own share. `startShare()` begins it, `stopShare()` ends it, and `isSharingOut()` tells you whether you are currently sharing. An application with its own custom share source creates an `IZoomVideoSDKShareSource` object and hands it to `startSharingExternalSource()`.

```cpp
IZoomVideoSDKShareHelper* share = video_sdk_obj->getShareHelper();

IZoomVideoSDKShareSource* source = new MyShareSource();
share->startSharingExternalSource(source);

bool isSharing = share->isSharingOut();
```

Incoming content is reached through the person who is sharing. An `IZoomVideoSDKUser` has a `GetSharePipe()` method, and subscribing to that pipe delivers the user's share. A pipe is an `IZoomVideoSDKRawDataPipe*` at Level 4 of the hierarchy, and `GetVideoPipe()` returns the same type for the user's video. The user object also identifies its participant through `getUserName()` and `getUserGuid()`, reports roles through `isHost()` and `isManager()`, and returns an `IZoomVideoSDKAudioStatus*` from `getAudioStatus()`.

Configuration lives in a third place, the settings helpers. The Share Helper should not be confused with `IZoomVideoSDKShareSettingHelper`, which comes from `getShareSettingHelper()` and configures share settings. It has two siblings. `getAudioSettingHelper()` returns `IZoomVideoSDKAudioSettingHelper`, with `setMicVolume()` and `setSpeakerVolume()`. `getVideoSettingHelper()` returns `IZoomVideoSDKVideoSettingHelper`, on which the guide shows the call `setOriginalSizeMode(true)`.